Sofia runs a pipeline that pulls invoice fields into a database, and her code trusts that every reply fits the expected format. Her dashboard also shows the model's reasoning summary as it arrives. She is about to upgrade models and asks what might break.

Both features change on the Claude Platform with Claude Opus 5.6 (`claude-opus-5-6`) and Claude Sonnet 5.6 (`claude-sonnet-5-6`). Structured outputs, which shape a response to a schema the developer supplies, no longer guarantee a schema match on either model. Her parser cannot assume a reply conforms and needs to check it. Thinking summaries, the condensed accounts of the model's reasoning, no longer stream on either model, so her live display of them will not fill in as before.